**A discovered skill that Claude never invokes (Claude Agent SDK)**

Suppose `.claude/skills/security-check/SKILL.md` exists and your Claude Agent SDK session discovers it, yet Claude never runs it. Begin troubleshooting with the list of skill names that your code passes to `query()`. A name left off that list is out of Claude's reach even though the file was found. The list lives in the `skills` option, and adding the missing name lets Claude invoke the skill. Sessions that omit `skills` enable discovered skills by default, so this check matters only when you passed a list.

```typescript
// TypeScript: security-check added to the list
const options = {
  skills: ["pdf", "security-check"]
};
```